No separate add-on is needed for Claude Enterprise customers to scan their code with Claude Mythos 5: Anthropic bills these scans as standard token usage under the plan the customer already has. The scans look through a codebase for vulnerabilities and propose patches that a human then reviews. They moved to Mythos 5 on August 21, 2026, inside a product that was then in public beta for Enterprise customers, called Claude Security.